**Could someone lay out every edit needed to get a new credential into the `cma-server` container? First time running self-hosted Claude Managed Agents with Docker Compose.**

The container receives only the variables named in the `environment:` list of the `cma-server` service in `docker-compose.yml`. Add the variable's name there, and set its value in `.env`.

For a credential that's a file, place it beside `docker-compose.yml` and add a line to the `x-server-mounts` list:

```yaml
- ./gcp-key.json:/etc/cma-server/gcp-key.json:ro
```

After the first colon comes the path inside the container, here `/etc/cma-server/gcp-key.json`. That path is what you give as the variable's value in `.env`, or as the value of the setting that names the file. Finish with `docker compose up -d`, because a restart doesn't reread `.env`.